**New to this. What does a minimal two-turn cache diagnostics setup look like in the Python SDK?**

Cache diagnostics compares consecutive Claude API requests to explain prompt cache misses, so you need two calls. Turn 1 opts in with `None`. Turn 2 keeps the same system prompt, extends the history with the assistant's reply and a new user message, and references `r1.id`.

```python
import anthropic

client = anthropic.Anthropic()
SYSTEM = "You analyze a product manual. <document>...</document>"

r1 = client.beta.messages.create(
    model="claude-opus-5-6",
    max_tokens=1024,
    cache_control={"type": "ephemeral"},
    system=SYSTEM,
    messages=[{"role": "user", "content": "Summarize chapter 1."}],
    diagnostics={"previous_message_id": None},
)

r2 = client.beta.messages.create(
    model="claude-opus-5-6",
    max_tokens=1024,
    cache_control={"type": "ephemeral"},
    system=SYSTEM,
    messages=[
        {"role": "user", "content": "Summarize chapter 1."},
        {"role": "assistant", "content": r1.content},
        {"role": "user", "content": "Now chapter 2."},
    ],
    diagnostics={"previous_message_id": r1.id},
)
```

The comparison result is available as `r2.diagnostics`.